**Q: I need industry benchmarks to judge our campaign ROI. Isn't Claude's Research feature just a web search with a fancier name?**

Research works differently from a simple search. When you use it, Claude dives deep across all your connected tools as well as online sources. The process takes a few minutes, and the result is a thorough report with citations that you can verify. That makes Research a fit for competitive benchmarking: have it find industry benchmarks, then compare your campaign performance, including return on investment, against them. Allow for the wait when you plan the task.